A two-person company makes a grant-writing assistant for nonprofits, and several of those nonprofits now pay for their own Claude requests. One founder prefers clicking through a dashboard, the other wants everything scripted, and they assume they must pick one.

Linked billing in Claude Platform OAuth supports both. Once a customer links its Claude organization to the app, the app owner manages that customer from the Claude Console and from the app's own back end. Management covers seeing usage, unlinking a customer, linking it again, and moving it to another organization or off its API key.

The founders should weigh one warning. Claude Platform OAuth is a Beta Service, meaning prerelease software provided under their agreement with Anthropic. Endpoints, parameters and behavior can change during the beta, and it might not be suitable for production use.